Personal Finance in Claude is opened from the Claude sidebar. Anthropic's beta announcement of November 5, 2026 gave a short way to get started: once Personal Finance appears in the sidebar, the user opens it and connects one account. The feature works with bank and card accounts, and Claude answers questions from their balances and transactions.